The refusal check is the opening step when a platform on Claude Platform moves a customer's traffic off Enterprise Frontier Safeguards (EFS). It consists of reviewing how to serve customers without EFS before any request is rerouted. The check matters because leaving EFS doesn't make requests safe from rejection: once the customer's approval ends, the workspace without EFS can also refuse them. Asking a customer who holds their own bucket, and then moving the requests, follow this step.